To reduce what Claude Desktop stores on disk between launches to the organization ID and its restrictions, leaving out the organization's name and whatever it has allowed, an administrator must use the Enterprise Admin Console. Putting the setting in an MDM profile, the local configuration file or a bootstrap server's response does nothing. A copy saved earlier is trimmed at the next launch that reaches the Admin Console. The setting, labeled "Keep only your organization ID and restrictions on disk", is the boolean `disableLocalConfigCache`, which arrived in version 2.7032.0 and is off by default.